The `custom-connector` skill in Claude for Manufacturing opens with a claim about the market: SAP and Infor have the largest installed base in manufacturing, and neither has an official MCP for business data. The skill adds that a large share of what runs a mid-market plant is on-prem, a decade old, and has a SQL database but no API at all. It treats this situation as ordinary, saying: "That is not a failure case. It is the normal case".